**We ping a chat channel with "report ready" on every `span.outcome_evaluation_end`, and people are getting the ping two or three times per task. Is Claude Managed Agents duplicating events?**

Those are most likely separate grading rounds. In Managed Agents (beta), the grader emits one end event for each iteration that it scores against your outcome's rubric, and the `result` field says whether work continues. With `needs_revision`, the agent starts another iteration, so another round follows. With `satisfied`, the outcome is over: that result is terminal and the session moves to `idle`.

Gate the message on the verdict. In Python, with the event as a parsed JSON dict:

```python
def report_ready(event):
    return (
        event["type"] == "span.outcome_evaluation_end"
        and event["result"] == "satisfied"
    )
```

The results `max_iterations_reached`, `failed` and `interrupted` also end an outcome, so give them their own messages.